To check that chartkit renders properly, Claude runs a short script through `python3 -c`, makes sure the resulting PNG is not empty, and reads the image back to inspect it. After adding the skill's scripts directory to `sys.path`, importing `chartkit as ck` and importing `matplotlib.pyplot as plt`, the script runs these lines:

```python
c = ck.theme()
fig, ax = plt.subplots(figsize=(8, 4))
ax.bar(['A', 'B', 'C'], [10, 30, 20], color=c.accent, width=0.5)
ck.finish(ax, title='chartkit smoke test')
print(ck.save(fig, '/tmp/ck_smoke'))
```

This minimal render is the verification step of the graphing skill in the claude-tag-data-viz plugin.